**When `Cleanup()` runs in the Zoom Video SDK disposal fix**

`Cleanup()` runs under two conditions in the disposal code that the Zoom plugin's Windows Video SDK guide recommends for its C# samples: `disposing` must be true, and the `_disposed` flag must still be false.

```csharp
if (!_disposed)
{
    if (disposing)
    {
        Cleanup();
    }
    _disposed = true;
}
```

This logic is the body of the protected virtual `Dispose(bool disposing)`. The value `true` comes from the public `Dispose()`, which also calls `GC.SuppressFinalize(this)`, while the finalizer passes `false` and so skips `Cleanup()`. Together these members form the guide's `IDisposable` fix for the class `ZoomSDKInterop`, whose finalizer is `~ZoomSDKInterop()`.